**Q: First time building on this. At what point can a customer say "never bill me more than X a month" for my app, and can they skip that step?**

They get the chance during approval. The Linked billing approval page has a screen titled **Set a monthly spend limit**, where the customer enters your app's spend cap. The field is blank when the screen opens, and amounts are whole US dollars, such as 200.

Skipping takes two actions: clicking **Continue without a limit** and then confirming. That choice saves no new cap, so an earlier cap for your app or the customer's default cap still applies (other rules hold until your app is live). Linked billing is part of the Claude Platform OAuth beta.